A protocol writer at a contract research organization has a house format that every document follows. A colleague in the same office has no format of his own and just wants to get started.

Both are covered by Step 2.5 of the Clinical Trial Initialization Skill, the opening file of the clinical-trial-protocol skill in Anthropic's anthropics/healthcare repository. The step is optional and has Claude offer a custom protocol template with a prompt that includes these lines:

```
If you have a template file (.md format), you can:
- Drag and drop it into this chat now, OR
- Type 'skip' to use the default templates in the assets/ folder
```

The writer drags her `.md` file into the chat. Her colleague types `skip`. If a user skips or provides nothing, the workflow continues without a custom template and uses the default templates from the `assets/` directory.